# Memo to a new teammate: where each instruction belongs in a computer use request

You'll be writing requests for our Claude Opus 5.5 agent, which drives LibreOffice through the Claude API's computer use toolset, `computer_toolset_20260801`. Instructions reach the model from three places.

The first is written for you. Once the computer use tool is in a request, the API generates a system prompt specific to it. That prompt resembles the ordinary tool use one, but it opens by telling Claude that its functions include a sandboxed computing environment and that it can't inspect files or interact with external resources except by invoking those functions.

The second is our `system` parameter, which the API still respects and builds into the combined prompt. Put standing advice there: tips for problems we keep hitting and instructions for tasks we know about in advance. Claude often sends several actions in one turn, called a batch action, and this line makes each batch close with a look at the screen:

```python
response = client.messages.create(
    model="claude-opus-5-5",
    max_tokens=4096,
    system="End each group of actions with a screenshot so you can verify the result before continuing.",
    messages=messages,
    tools=[{"type": "computer_toolset_20260801"}],
)
```

Here `client` is our Python SDK client and `messages` is the conversation so far.

The third place is the user turn. Define the task clearly and spell out every step. When the job repeats, as our weekly spreadsheet export does, add example screenshots and tool calls from a run that succeeded. Order matters inside the `content` array too: the instruction text goes ahead of the screenshot image, because describing the target before the image is processed improves click accuracy.